**Approving again in Claude Platform Linked billing (beta)**

A customer "approves again" when you send them through your OAuth app's approval for a user profile that already has a connection, the link between that profile and their Claude organization. The code exchange that follows has no single outcome. Its result is decided by two sets of scopes: those that the existing connection holds and those in the new approval. Depending on them, the exchange keeps the connection and issues a new access token, returns `invalid_grant`, or replaces the connection.